**Q: I patched a streaming bug in `MessageStream` in the Anthropic TypeScript SDK. That's the only stream class I need to touch, isn't it?**

No. In anthropics/anthropic-sdk-typescript, `MessageStream` and `BetaMessageStream` are parallel, and the repository's CLAUDE.md lists "Fixing one stream and not the other" among the common mistakes. Carry the fix over to `BetaMessageStream` as well.

Both classes are the stream accumulators, which ties them to a second mistake on that list: dropping a new `message_delta` field. When such a field appears, both accumulators need to keep it. If the fix involves a failure path, the guide says to report a stream error only through `#handleError`.